**How the SNOMED CT Terminology listing describes SNOMED CT**

The SNOMED CT Terminology connector's listing on the Claude marketplace makes two claims about the terminology behind it. It calls SNOMED CT "the world's most comprehensive clinical terminology", and it says that SNOMED CT is used in electronic health records across more than 80 countries. The connector, which gives Claude access to SNOMED CT, is built and maintained by SNOMED International.